**Q: If I have Claude Code refactor a function, do I still have to hunt down all the callers myself?**

No. Claude Code, Anthropic's agentic coding tool, can edit files across your whole project, not just one file at a time. Refactoring is a good example: it can rework a function and update every file that references it. A request could look like this:

```
Refactor the formatDate function and update every file that uses it.
```

Review the result afterward, since Claude Code can make mistakes such as introducing a bug or misreading what you intended.